Even where an Access Transparency transparency log endpoint (beta) normally answers with text or binary content, failures arrive as JSON. An expired, deactivated or invalid key yields `401`, and a key missing the needed scope yields `403`. Temporary unavailability of the log shows up as `503` and calls for a retry with backoff. Exceeding the Compliance API rate limit, which these endpoints share for each parent organization, yields `429`, and the client should respect `retry-after`. The format for all of them is the standard Compliance API JSON error envelope.